**I'm a product manager and I'm always waiting on analysts to pull data for me. I assumed PayPal's product people still route every data request through engineering, even with Claude. True?**

Not according to PayPal's Claude case study on claude.com. It reported that teams in PayPal's product organization could self-serve their product analysis and dashboard creation through Claude. To support data access, PayPal's product team built its own custom MCP server for data queries and retrieval. The case study says this server reduced the product team's reliance on engineering and data analysts. Note that the claim is a reduction in reliance, not its elimination.